**Lecture notes: whose tools does delegated work get? (Claude Managed Agents, beta, Python SDK)**

A coordinator is the agent that delegates in a multiagent session. Its own tools are declared in `tools`, apart from the `multiagent` block:

```python
tools = [{"type": "agent_toolset_20260401",
          "default_config": {"permission_policy": {"type": "auto"}},
          "configs": [{"name": n, "enabled": False} for n in ("web_fetch", "web_search")]}]
```

This grants the agent toolset with the `auto` permission policy and disables both web tools.

*Listed agents.* Members of `subagents.predefined_agents` bring the model and tools from their own configs. This is how a team gets cheaper workers or narrow tool sets.

*Inline agents.* These are agents the coordinator defines itself. They use the coordinator's model and every tool it has, so a worker's narrow tool set does not constrain them. `subagents.inline_agents` is on unless set to `{"type": "disabled"}`.

*Workflow runs.* Dynamic workflows have a separate member with its own worker list. With workflows on, list the chosen workers in `workflows.predefined_agents` and disable inline agents there as well.

```python
multiagent = {
    "type": "multiagent_20261001",
    "subagents": {
        "type": "enabled",
        "predefined_agents": [
            reviewer.id,
            {"type": "agent", "id": test_writer.id, "version": 4},
        ],
        "inline_agents": {"type": "disabled"},
    },
    "workflows": {"type": "enabled", "predefined_agents": [reviewer.id],
                  "inline_agents": {"type": "disabled"}},
}
```

Here runs use the reviewer, and ordinary delegation is limited to the two listed agents.

*Which version of a worker?* The test writer is fixed at version 4. Dropping `version` from that reference would pin the latest version as of the coordinator's save. The bare `reviewer.id` string references the latest version of the stored reviewer.

The `multiagent_20261001` type is not accepted on Amazon Bedrock, which takes only `coordinator`.